# Worked Example: Accounting for All 18 Tools in the CNA TAIWAN NEWS Connector

The CNA TAIWAN NEWS connector (中央社新聞), which gives Claude access to the database of Taiwan's CNA, lists 18 tools in the Claude marketplace. This exercise sorts the names into groups and keeps a running total until it reaches 18.

**Step 1: the news tools.** Four names start with `cna-news-`. They are `cna-news-qsearch`, `cna-news-single`, `cna-news-latest-newslist` and `cna-news-latest-category`. The total stands at 4.

**Step 2: the photo and video searches.** This group holds `cna-newscast-search`, `cna-video-footage-search`, `cna-video-news-search` and `cna-photo-search`. Four more tools bring the count to 8.

**Step 3: the fact-check tools.** The smallest prefixed family has three members, `fact-check-review`, `fact-check-guide` and `fact-check-publish`, which raises the sum to 11.

**Step 4: the render tools.** Adding `render-timeline`, `render-newspaper`, `render-knowledge-graph` and `render-brief` takes the total to 15.

**Step 5: the remainder.** Subtracting 15 from 18 leaves three tools unplaced. They are `o-info-search`, `cna-word-map` and `cna-translation-lookup`, and with them the count is complete: 4 + 4 + 3 + 4 + 3 = 18.

**A check by prefix.** Sorting the same names by their opening characters gives a second route to the answer. Ten tools begin with `cna-`: the four news tools, the four photo and video searches, `cna-translation-lookup` and `cna-word-map`. Four begin with `render-`, three begin with `fact-check-`, and one, `o-info-search`, stands alone. The sum 10 + 4 + 3 + 1 also equals 18.